**Replying under a Claude Tag digest post**

A reply under a Claude Tag digest post is the way to steer the weekly status summary that Claude publishes in a team's channel through a routine, its scheduled standing work. The reply can do either of two things: correct the post, or ask Claude to watch one item. Anyone in the channel can write it. Claude takes the correction or the watch request and includes it in the next digest.